**Q: My internal server lives at `https://wiki-mcp.example.corp:8443/mcp`. Can I paste that straight in as a route for a Claude Enterprise MCP tunnel?**

Not as written. A route pairs a name with a server's internal URL, and that URL must be `scheme://host:port` with no path, so remove `/mcp`. Because the scheme is `https://`, the proxy settings also need either `include_system_cas` or a mounted `ca_file`. The route's name is limited to lowercase letters, digits, and hyphens, so `wiki` or `wiki-2` works. In the Helm chart's `values.yaml`, the entry looks like this:

```yaml
gateway:
  config:
    routes:
      wiki: https://wiki-mcp.example.corp:8443
```

The tunnel stack can't go without routes: it needs at least one.